Claude Tag, the product that brings Claude into Slack, can hand coding work over to Claude Code, Anthropic's agentic coding tool. When someone tags Claude in a bug report or a feature discussion, Claude can spin up a Claude Code session that uses the surrounding context. The coding task therefore starts directly from the Slack conversation in which the bug or feature was raised.